# Decision guide: which command revives sessions after stopping `claude remote-control`?

`claude remote-control` runs a server on your machine that lets claude.ai/code and the Claude mobile app reach local Claude Code sessions. Pressing Ctrl+C stops it, and its sessions stop answering from your phone or browser. Claude Code doesn't archive them, provided that no other `claude remote-control` was running in that directory and that you didn't start this one with `--no-create-session-in-dir`. Each command below must run in the same directory.

**You want the server's sessions served again.**

```bash
claude remote-control
```

This works within 30 days of the stop, or within your `cleanupPeriodDays` setting when that is shorter. If the server first ran in this directory before Claude Code v2.1.323, the window can still be about four hours. Afterward, open each session marked offline and send a message to reconnect it.

**You want only the session the server started with.**

```bash
claude remote-control --continue
```

The window is about four hours after the server stops, and the command exits when that session ends. When the directory has no record, Claude Code takes the newest one from the repository's other git worktrees.

**You want one specific session.**

```bash
claude remote-control --session-id <id>
```

Copy the ID from the session's URL at claude.ai/code: it is the text after `/code/` and before any `?`. Only that session comes back, and the command exits when it ends.

**You archived the session in the meantime.** Use `--continue` or `--session-id`, which unarchive it on Claude Code v2.1.228 or later.